`reinvent` is effectively the only environment in the archived riv2025-long-horizon-coding-agent-demo repository, and it is production. No staging or dev tier exists. The Makefile's `ENVIRONMENT` variable determines the CloudFormation stack name suffix and affects secret paths in Secrets Manager. Local runs follow a different code path that doesn't use AWS Bedrock AgentCore:

```bash
make launch-local
```